# Troubleshooting: part of a Claude Code custom theme looks unchanged

These entries apply to custom themes in the Claude Code CLI, the JSON files in `~/.claude/themes/` whose `overrides` object assigns colors to named tokens. Check spelling first, because unknown tokens and invalid color values are ignored.

**The spinner animation looks mismatched after an accent change.**
The lighter color in the spinner's animated gradient comes from a separate shimmer token. Six tokens have one: `claude`, `warning`, `permission`, `promptBorder`, `inactive`, and `fastMode`. Their partners are `claudeShimmer`, `warningShimmer`, `permissionShimmer`, `promptBorderShimmer`, `inactiveShimmer`, and `fastModeShimmer`. Override the partner along with the base token.

**`selectionBg` has no effect.**
Claude Code uses this token, the background of mouse-selected text, only in fullscreen rendering mode, where you scroll inside Claude Code instead of using the terminal's scrollback. The same limit applies to `userMessageBackgroundHover`, which sits behind a hovered or expanded message, and to `composerSidebarBackground`, which fills the panel beside the conversation, such as the diff panel or a mod's pane. Run `/tui fullscreen` to switch renderers. In screen reader mode, that command prints an explanation instead of switching, except in attached background sessions.

**Diff colors revert to the preset after rejecting an edit.**
A rejected edit is shown as a dimmed diff with its own backgrounds. Set `diffAddedDimmed` for its added lines and `diffRemovedDimmed` for its removed lines.

**The input border ignores the theme during a shell command.**
`promptBorder` sets the input box border, but while you enter a `!` shell command the border color comes from `bashBorder`. Give both tokens a value.